**Q: How does Claude find the deferred work in a post-parity burndown, and how do I know it didn't miss any?**

The Claude Code Migration Kit's post-parity burndown prompt, `prompts/06-post-parity.md`, from Anthropic, tells Claude to use a workflow and collect every `BUG(port)`, `TODO(port)` and `PERF(port)` marker from the target tree. These markers are what the bug-for-bug port deferred. The collection method is specified as "mechanical grep, not memory". For evidence, Claude must open its report with the per-marker counts as a receipt, and the prompt says what form that receipt takes: "the grep output, not a narrated total". A sentence from Claude stating how many markers it found would not meet the instruction. You should see the grep output itself at the top of the report.